A market-research firm has built agents that rely on several tools and tuned settings, all tested on a self-hosted Claude Managed Agents server that calls the Claude API. Management now asks the developer to pick between Amazon Bedrock and Microsoft Foundry by Friday, assuming that the agents will have the same capabilities everywhere.

That assumption needs checking first. On a self-hosted server, the inference provider is the destination for model calls, chosen with `inference.provider` (`anthropic`, `bedrock`, `vertex`, `foundry`, or `gateway`). Certain tools and agent settings depend on which provider is in use.

Model names carry over, because the server translates Claude API model IDs for any provider that serves the model. Tools and settings are a separate question. Before choosing, the developer should list what the agents use and compare that list with the "Feature support by inference provider" reference for self-hosted Claude Managed Agents.